New hires at an architecture practice keep logging in to Claude Desktop with their personal Claude accounts, then ask why the firm's setup is missing. Ingrid, the office's sole administrator, has taped a note to each monitor telling them not to.

She can remove the option through managed configuration. Claude Desktop v1.3834.0 (2026-04-21) added `disableDeploymentModeChooser`, a boolean key whose purpose is to disable Claude.ai sign-in. The name is easy to overlook in a search, because it mentions neither sign-in nor Claude.ai.

`disableDeploymentModeChooser` is an MDM key name, the form used when settings are deployed as a plist or through the registry. Ingrid adds it to the firm's device profile with the value `true`. It first shipped in v1.3834.0, so she brings any older installs up to that release or a later one.